**A gateway that doesn't look in `Authorization`**

The `ant` CLI puts the Claude API key in the `Authorization` header, yet a proxy or gateway may insist on `X-Api-Key`. Clearing `ANTHROPIC_API_KEY` and `ANTHROPIC_AUTH_TOKEN` keeps `Authorization` from going out alongside the key, which travels as a custom header:

```bash
unset ANTHROPIC_API_KEY ANTHROPIC_AUTH_TOKEN
ANTHROPIC_CUSTOM_HEADERS="X-Api-Key: <key>" ant models list
```

A command run with `--profile` (a named profile) skips that line when no key or token is piped in. The mechanism, `ANTHROPIC_CUSTOM_HEADERS`, needs the latest `ant` and has no effect on Claude Models on Google Cloud (Anthropic managed).